**`inferenceModels`: the effect of putting another model first**

`inferenceModels`, the model list for third-party (3P) deployments, changed in Claude Desktop v20.12914.0 (2026-12-31). Putting another model first now replaced most users' earlier picks, also for scheduled tasks on Default model. Users could pick again afterward. If the new first entry was a newer model of the same family, it replaced only that family's picks. Projects and Code folders kept a model that had been picked for them.